**The five Claude Tag categories in organization analytics**

Five category values exist for Claude Tag in the beta organization Analytics API of the Claude API. A category can be `"scheduled"`, `"proactive"`, `"monitoring"`, `"engaged"` or `"dm"`, so code that handles Claude Tag categories has these five strings to cover. The type that defines the set is named `BetaAnalyticsClaudeTagCategory`.

```
"dm"
"engaged"
"monitoring"
"proactive"
"scheduled"
```